**Q: I've built plenty of job systems, so just the design points, please: what follows from timing out a custom tool call in Managed Agents?**

Three points apply to async tools in Claude Managed Agents (beta, header `managed-agents-2026-04-01`).

- The time limit is yours. Set one for each call that your code answers.
- The effect is contained. When you end a call with a `user.custom_tool_result` event that has `is_error` set to `true`, the script that made the call gets the error, and the agent's other scripts continue.
- A repeat is possible. The agent might call the tool again after you end a call, so make a repeated call safe. A tool that sends an email, for example, shouldn't send a second copy when the call comes back.